# Worked Example: Reading a Pull Request Opened by Claude

A developer maintains the chatbot from the Claude with Amazon Bedrock course and finds a new pull request that nobody on the team wrote. It came from the automated debugging workflow, a GitHub Action that passes production logs to Claude.

## How the pull request came to exist

Claude went through the CloudWatch logs, discarded duplicates, and isolated the unique errors. For each error it attempted a fix by changing the appropriate code. The workflow then committed the changes and opened the pull request automatically, which was possible because the workflow had proper repository write permissions.

## What it contains

Fixes from this workflow come with detailed explanations of what went wrong and how it was resolved. This pull request has three sections, "Error", "Root Cause" and "Fix Implemented", which together give the corrected model ID in `lib/ai/providers.ts`.

The explanation covers the following findings:

- The production environment was using an invalid model identifier.
- A typo in the model ID caused the error, and only the production configuration referenced that ID.
- Claude found the correct model ID format and updated the configuration file.

## What the developer does next

The pull request lets the developer verify the fix before merging. In this case that means reading the stated root cause, opening the change to `lib/ai/providers.ts`, and confirming that the corrected model ID is the one the application should use. Once satisfied, the developer merges the pull request.